**Briefing: which Zoom plugin skill handles access, resources, video and in-client apps**

The Query Routing Playbook is a reference file of the `zoom-general` skill in the Zoom plugin, a partner-built Claude plugin kept in Anthropic's knowledge-work-plugins repository on GitHub. It has Claude treat `zoom-general` as the layer that routes and orchestrates, and keep product-specific logic out of it whenever a specialized skill exists. Its routing rules match a signal in the developer's query to a skill and give a reason for each match. Five of those matches are set out here.

| What the query is about | Skill | Reason given |
|---|---|---|
| OAuth, scopes, S2S, token strategy | `zoom-oauth` | Authentication and authorization design |
| API operations on meetings, users, recordings or reports | `zoom-rest-api` | Server-side Zoom resource management |
| Embedding full Zoom meetings or webinars | `zoom-meeting-sdk` | Meeting runtime integration |
| Building a custom video session experience | `zoom-video-sdk` | Custom media UX runtime |
| An app that runs inside the Zoom client | `zoom-apps-sdk` | In-client app model and APIs |

The word "meeting" alone does not decide the route. An API operation on meetings is server-side resource management and goes to `zoom-rest-api`, while embedding a full meeting is runtime integration and goes to `zoom-meeting-sdk`. The three SDK skills are also separate routes: `zoom-meeting-sdk` for embedded Zoom meetings and webinars, `zoom-video-sdk` for a custom video session, and `zoom-apps-sdk` for an app whose home is the Zoom client itself.